Fraud checks give the end customer one of two results, "Approved" or "declined", after the customer makes a purchase. Claude Platform classifies the typical fraud check as a non-promptable offering, and the stated reason is limited instructions and output. Non-promptable is one of the platform's two classifications for offerings, alongside promptable, and the choice depends on what end customers can do. Here their action is the purchase itself.